When the intervention under study is a medical device, the draft protocol needs to explain what the device is and where it stands with regulators. Claude describes its size, materials, components, principle of operation and intended use per proposed labeling, summarizes the Instructions for Use, gives the regulatory classification, discusses predicate devices if the 510(k) pathway applies, and reviews clinical experience with predicate or similar devices. These four parts make up the Device Background in the clinical-trial-protocol skill of anthropics/healthcare.